A data engineer notices that Claude Code, started from her laptop's own shell, cannot find the compiler and libraries her pipeline depends on. Those are installed only in the project's Docker environment.

Installing Claude Code inside the dev container, the isolated Docker environment her editor connects to, removes the mismatch. In this arrangement she browses and edits files in the editor just as before. The integrated terminal, the language servers and the build tools run inside the container, and Claude Code runs there with them. Her repository on the host is bind-mounted into the container as the workspace.

Because Claude Code lives beside the rest of the toolchain, it sees the same files, dependencies and tools that her builds use. The editor has to support the Dev Containers spec, as VS Code, GitHub Codespaces, JetBrains IDEs and Cursor do.